Every tender season, Rosa's small sales support group spends long stretches assembling answers to bids. She asks whether any consulting firm has built a tool for this and what time it saved.

Quantium did, as part of its adoption of Claude. Anthropic's case study gives it as the example of how AI changed the way Quantium's staff handle complex documentation: the team built an AI system to help write business proposals and bid responses. The reported effect was a cut in work time of up to 90%. Rosa should keep the words "up to," since 90% is the upper end that the case study reports for Quantium. The same case study also says complex client proposals at Quantium took hours instead of weeks with Claude.